**Questions and Answers: Justin Steele, Co-founder of Kindora**

Kindora is a Claude-based grant prospecting platform for nonprofits. These answers draw on Anthropic's case study of the company.

*What did Steele do before Kindora?*
For a decade he led one of the largest philanthropy teams at a major tech company, where the giving he oversaw across the Americas came to nearly $700M in total.

*What did that work teach him about funders?*
Program officers, who sit on the funder side, have specific priorities. Steele says they only "want to talk to you if you're in my area of interest." The case study adds that broad outreach rarely leads anywhere.

*How did Kindora get started?*
Other nonprofit leaders began asking Steele to run funder matches for them. In April 2025 he started building Kindora with co-founder Karibu Nyaggah, a business school classmate of 25 years, and the two hired a developer to move Steele's prototype toward a real product.

*Is Steele a software developer by training?*
No. His background is chemical engineering and philanthropy, and he had built no web applications until he started coding with AI tools a few years earlier.

*Who develops Kindora's features?*
According to the case study, Steele had done all of the development himself through Claude Code since December, taking features directly from user requests.

*Who does he think can build tools like this?*
"If you have a little bit of computational thinking mindset, you can do this," Steele said. In his view the social impact sector stands to gain the most from AI yet has been the slowest to engage. "The people who are closest to the problem have the best solutions," he said. "This window won't be open forever."